Reaching a particular report inside PocketSmith can begin with a description given to Claude. Once the user says which report they need to see, they receive a deep link, a link pointing at that exact report in the PocketSmith personal finance software. The Claude marketplace connector that provides this shortcut, according to PocketSmith's listing, is PocketSmith Complete Access.